**Lecture notes: two beta names for three context edits in Go**

Context management lets a Claude API request state how its own conversation context should be edited. In the Anthropic Go SDK, both compaction and context editing are beta features, and a request that uses them has three distinguishing parts.

1. *The parameter type and method.* The request is an `anthropic.BetaMessageNewParams`, sent with `client.Beta.Messages.New(ctx, params)`.
2. *The edits.* `ContextManagement` holds an `anthropic.BetaContextManagementConfigParam`, and its `Edits` slice lists what to apply.
3. *The beta name.* `Betas` must contain the entry that matches the edit.

Parts 2 and 3 have to agree, and the mapping is not one to one:

| Edit type | Required beta |
|---|---|
| `BetaCompact20260112EditParam` (compaction) | `compact-2026-01-12` |
| `BetaClearToolUses20250919EditParam` (clears old tool results) | `context-management-2025-06-27` |
| `BetaClearThinking20251015EditParam` | `context-management-2025-06-27` |

Compaction has a beta to itself, while the two clearing edits share the other one. The mistake to watch for is a clearing edit sent under `compact-2026-01-12`. The dates in the type names are a poor guide here: `20260112` lines up with the compaction beta, but neither `20250919` nor `20251015` appears in the name of the beta that those edits need.

As for spelling the entry, `Betas` has the type `[]anthropic.AnthropicBeta`, and its elements can be ordinary string literals. The context-management beta can also be written with a typed constant:

```go
Betas: []anthropic.AnthropicBeta{"compact-2026-01-12"},

Betas: []anthropic.AnthropicBeta{"context-management-2025-06-27"},

Betas: []anthropic.AnthropicBeta{anthropic.AnthropicBetaContextManagement2025_06_27},
```

The first line serves compaction. The second and third are two ways of naming the beta for the clearing edits.